**Code review: a Terraform MCP toolset for an issue-triage agent**

The change under review configures an agent in Claude Managed Agents (beta) through the Terraform provider. The agent already declares a Model Context Protocol (MCP) server named `github`, and it only has to read individual issues. The author submitted this `tools` argument on the `anthropic_beta_agent` resource:

```hcl
tools = [
  {
    mcp_toolset = {
      mcp_server_name = "github"
      configs = [
        { name = "delete_repository", enabled = false },
      ]
    }
  },
]
```

*Structure.* The shape is correct. The provider expects the toolset as a nested `mcp_toolset` object inside `tools`. The `mcp_server_name` also matches the declared server, which matters because the API refuses a toolset that points at no server, as well as a server that no toolset references.

*Scope.* Omitting `default_config` and marking one entry `enabled = false` disables that single tool and leaves the rest on. That pattern fits an agent that needs most of a server. This agent needs one tool, so the reviewer asks for the reverse:

```hcl
tools = [
  {
    mcp_toolset = {
      mcp_server_name = "github"
      default_config  = { enabled = false }
      configs = [
        { name = "get_issue", enabled = true },
      ]
    }
  },
]
```

With the default switched off, only `get_issue` is available. Should the server operator publish new tools, they remain disabled until the team reviews them and adds them to `configs`.